An `@` file reference in Claude Code puts a file's content into the conversation without waiting for Claude to read it.

```text
Explain the logic in @src/utils/auth.js
```

Inclusion depends on size. The content is added when it fits the token limit of the Read tool (one of Claude's tools for opening files), which is 25,000 tokens by default. A text file larger than 256KB isn't included.